**"Just train it on our class policies"**

The owner of a dance studio hands a developer twelve pages on make-up lessons and recital fees and asks to have Claude "trained" on them. What she wants is for Claude to consult those pages when parents ask questions.

Two different things are involved. Training data is the large corpus that a language model learned from. The context window is the text the model can reference while producing new text, a kind of working memory. The studio's pages belong in the second.

Retrieval augmented generation (RAG) is the technique for this. The app treats the policies as an external set of documents, retrieves the part relevant to a parent's question, and passes it into the context window with that question. Claude can then use information from beyond its training data.